**I script most of our org administration against Anthropic's Admin API. Planning to point those scripts at Claude Models on Google Cloud (Anthropic managed) too. And how do I get into the Console there?**

Expect most of those scripts to have nothing to call, since most of the Admin API is not offered on Claude Models on Google Cloud (Anthropic managed). Check each route your scripts use before relying on it. Organization-level routes (paths starting `/v1/organizations/`) need `roles/claude.admin`.

You reach the Claude Console for this platform from the Google Cloud console. Among the predefined IAM roles, `roles/claude.admin` alone can open it; `roles/claude.user` and `roles/claude.viewer` cannot. For a task that can be done either in the Console or through the API or the `ant` CLI, use the API or `ant`.